`state` is a read-only nested attribute of the `anthropic_beta_telemetry_destination` data source in the Anthropic Terraform provider. It reports whether an OpenTelemetry destination receives deliveries, and its nested schema has two attributes, `enabled` and `disabled`. Terraform does not change `state`; the data source only shows it.

```hcl
output "state" {
  value = data.anthropic_beta_telemetry_destination.example.state
}
```